A picture 5000px wide fits within Claude's limits when it is the only image in a request, yet it is too wide once a second image joins it. The reason is the two-tier dimension limit of Claude's vision feature described in the Claude Academy course on Google Cloud's Vertex AI: multi-image requests allow at most 2000px in height or width, while a request with a single image allows up to 8000px.